Four roles can be assigned to a service account when it is added to a workspace through the Claude API: `"workspace_user"`, `"workspace_restricted_developer"`, `"workspace_developer"` and `"workspace_admin"`. A request to the beta Create Service Account Workspace Member endpoint picks one of these strings and sends it in the JSON body. The field that holds the choice is `workspace_role`, whose type is `BetaNoBillingWorkspaceRole`.